A cookbook publisher's sync tool saves each claude.ai project attachment under its listed name and opens anything that was a Word manuscript in a Word viewer. The viewer has nothing it can open, because the manuscripts come back as text.

When claude.ai converts a document such as a Word file to text as it is added to a project, the Compliance API lists it as a `project_doc`. Every `project_doc` has an ID starting with `claude_proj_doc_` and a `mime_type` of `text/plain`, whatever format the author began with. Its content comes from Get project document content. Download file content is for the other attachment type, `project_file`, which covers uploads like PDFs and images.

The tool should read `type` from List project attachments, route `project_doc` entries to Get project document content, and show them in a text viewer. The endpoints are available only to Claude Enterprise organizations, using the `read:compliance_user_data` scope.